**`useApp` and `useHostStyles` in a React MCP App**

`useApp` and `useHostStyles` are React hooks from `@modelcontextprotocol/ext-apps/react`. `useApp(options)` creates and connects the `App` instance for the widget. `useHostStyles(app, hostContext)` applies the theme, CSS variables and fonts that Claude supplies as host, and re-applies them on the `hostcontextchanged` event, which fires on updates such as the user toggling dark mode.

```tsx
import { useApp, useHostStyles } from "@modelcontextprotocol/ext-apps/react";

function Widget() {
  const { app } = useApp({
    appInfo: { name: "my-app", version: "1.0.0" },
    capabilities: {},
  });
  useHostStyles(app, app?.getHostContext());
  return <div className="card">…</div>;
}
```